**Why a repeated message may not reach Claude**

When the same text lands in a Claude Code session twice within a short window, the identical repeat is dropped. Repeated messages are also subject to a rate limit that is applied per sender. Both measures run on the receiving side, and their purpose is to throttle message loops between sessions. A slow back-and-forth on one machine can still stay under these measures and continue. Together they form part of the loop throttling in cross-session messaging, which applies on every platform and provider where the feature runs.